**Learning the outcome of an out-of-band MCP elicitation**

To find out how an out-of-band URL mode elicitation ended, a Model Context Protocol (MCP) client sends its original request again. The 2026-07-28 specification revision established this through the Multi Round-Trip Requests pattern, which left no place for a server-initiated completion signal or for the `elicitationId` that correlated it. A server that must still link one elicitation across several retries chooses its own identifier and encodes it in `requestState`.